**Q: What's the pattern called where one model splits up a job and farms it out to others? Any Claude examples?**

A: It's called orchestrator-workers. A central LLM (large language model) dynamically delegates tasks to worker LLMs and then synthesizes their combined results. The Claude Cookbook describes it in "Orchestrator workers", an Anthropic recipe from December 2024 in the Agent Patterns category.

A related Claude Cookbook recipe is "Using Haiku as a sub-agent", by Alex Albert, from March 2024. It analyzes financial reports by dividing the work between two Claude model families: Haiku sub-agents handle the extraction, and Opus handles the synthesis. Read the December 2024 recipe for the general pattern and the March 2024 one for an applied case.